**Laying out retrieved documents for Claude**

Owen runs a small bookshop's recommendation tool. He glues retrieved blurbs into one block of text with dashes between them and wants a clearer layout before sending them to Claude.

The Claude Cookbook's Pinecone RAG (retrieval-augmented generation) tutorial, published February 18, 2024 and written in Python for claude-2.1, uses a search template that it says Claude has been trained with. Each result becomes an `<item>` element whose `index` attribute counts from 1, and the text sits inside `<page_content>`. Newlines join the items, and `<search_results>` tags wrap the whole set:

```python
def format_results(extracted: list[str]) -> str:
    result = "\n".join(
        [
            f'<item index="{i + 1}">\n<page_content>\n{r}\n</page_content>\n</item>'
            for i, r in enumerate(extracted)
        ]
    )
    return f"\n<search_results>\n{result}\n</search_results>"
```

Owen passes his list of blurbs to `format_results` and places the returned string in the prompt.